**Where do per-model token counts and cost show up in the TypeScript Agent SDK?**

Result messages return them, using the `ModelUsage` type, which holds usage statistics for one model. Eight numeric fields are required, so you can count on them:

```typescript
inputTokens: number;
outputTokens: number;
cacheReadInputTokens: number;
cacheCreationInputTokens: number;
webSearchRequests: number;
costUSD: number;
contextWindow: number;
maxOutputTokens: number;
```

The first four count tokens: input, output, cache reads and cache writes. The type also defines optional fields, such as `thinkingTokens` and `provider`, that depend on your SDK or Claude Code version. Be careful with `costUSD`: the figure is an estimate computed on the client side, so label it as an estimate wherever your application displays it.